**What knobs trade cost for smarts on one model, and which comes first?**

*Sticking with a single Claude model per request, no fancy multimodel setup. What can I adjust to balance price and quality, and where do I begin?*

Claude Platform gives you five levers that position a single model between cost and intelligence:

- model choice
- effort
- re-running failures at a higher setting
- budgets and caps
- an elapsed-time clock

The starting point depends on your model. When a newer version of it exists, test that upgrade before anything else. When none exists, begin with an effort sweep, which means running your workload on the current model at different effort levels and comparing the results.